`ZoomSDKProvider` is a component exported by `@zoom/meetingsdk-react-native`, the React Native wrapper for the Zoom Meeting SDK. In the Meeting SDK React Native setup guide of the partner-built Zoom plugin (anthropics/knowledge-work-plugins), initialization consists of importing it, passing it a `config` object and placing the app inside it:

```tsx
import { ZoomSDKProvider } from '@zoom/meetingsdk-react-native';

<ZoomSDKProvider
  config={{
    jwtToken: '<MEETING_SDK_JWT>',
    domain: 'zoom.us',
    enableLog: true,
    logSize: 5,
  }}
>
  <App />
</ZoomSDKProvider>
```